Three scripts at a used-bookstore marketplace each read a hand-rolled settings file just to learn which workspace and which AWS location to call. The maintainer would like to delete that parsing code.

Claude Platform on AWS SDK clients read both values from the environment automatically. `ANTHROPIC_AWS_WORKSPACE_ID` holds the workspace ID, and `AWS_REGION` holds the workspace's region:

```bash
export ANTHROPIC_AWS_WORKSPACE_ID='wrkspc_01AbCdEf23GhIj'
export AWS_REGION='us-west-2'
```

These values are examples, so she replaces them with her own. The two belong together, because each workspace is bound to a single AWS region, and `AWS_REGION` should name that region. All AWS commercial regions are supported. The ID starts with `wrkspc_` and is listed under **Workspaces** in the Claude Console and on the AWS Console service page.